A literature-review assistant trims old reasoning with a simple counter: drop the oldest five pieces, keep the rest. In one conversation the cut lands inside an assistant turn where two pieces of reasoning sit directly side by side, so the first goes and the second stays.

That cut needs to move. Under preserved thinking on the Claude API, replayed thinking blocks are verified, and thinking blocks with no other block between them in an assistant turn are checked together. A client should leave out all of them or none of them. The fix is to make the trimmer treat adjacent thinking blocks in a turn as one unit. When the counter ends inside such a group, the code either extends the cut to remove the whole group or shortens it to keep the whole group. Removing oldest first remains allowed once the boundary respects these groups.